A circuit-design helper lets users change models from a menu at any point. Its developer wants a warning shown whenever leaving Claude Opus 5.6 or Claude Sonnet 5.6 would cost the next answer its earlier reasoning.

The rule is short. That reasoning lives in thinking blocks, and no other model reads Claude Opus 5.6's, including Claude Sonnet 5.6, Claude Fable 5.2 and Claude Mythos 5.2. Claude Sonnet 5.6's blocks are read by one other model, Claude Opus 5.6.

The warning therefore stays hidden only for Claude Sonnet 5.6 to Claude Opus 5.6, which keeps the reasoning. Every other move away from either model is a downgrade: the request returns 200, and the unreadable blocks are dropped for that request as `model_binding_mismatch`. They remain in the client's `messages` array. This has not yet been observed directly for the two 5.6 models.